**First-time founder here, and my MVP is stuck. I've got my data pulled together, but what do I actually ask Claude?**

Three questions are laid out in the MVP stage chapter of Anthropic's "The Founder's Playbook: Building an AI-Native Startup." They are for use after three or more iteration cycles without meaningful movement toward your benchmarks for product-market fit (PMF). Give Claude your retention data, user feedback and original problem hypothesis, then ask:

1. "Is there a segment in this data responding differently than the rest?"
2. "Is the gap between designed value and experienced value a positioning problem or a product problem?"
3. "What would have to be true for the current product to find genuine PMF, and is that scenario realistic given what you're seeing?"